Claude's NPI Registry connector searches a registry that contains millions of US healthcare providers, each identified by a National Provider Identifier (NPI). The entries fall into two types: NPI-1 for individual providers and NPI-2 for organizations. The registry includes physicians, nurses, therapists, hospitals, clinics and pharmacies, so the connector can find institutions as well as people.